Before signing off on a rollout, Henrik, an IT manager at an organization under HIPAA, asks how far his deny rules reach when an employee's Claude Code mod launches a program itself, through `$.process.run` or `$.process.spawn`.

The `hipaa-default` mod checks these calls, with stated limits. A content rule, such as `Bash(rm *)`, holds a command's plain form only. Neither a content rule nor a file rule holds what a program does once it runs, so a program that was allowed to start is not held by those rules afterward.

`PowerShell` rules work differently. They are not matched against the command. Instead, a `PowerShell` rule makes a process unreadable where the program is PowerShell or where there is no Bash, and the `unread-ceiling` rule refuses a person's mod's call that cannot be matched.